# What the Activity Feed can and cannot prove about deleted content

The Activity Feed is the record of events in Anthropic's Compliance API, served by `GET /v1/compliance/activities` and filterable with `activity_types[]`. It is good evidence that something once existed and weaker evidence that it still does.

**Presence of an event.** Suppose a chat read returns 404 with `Chat conversation not found: 'claude_chat_...'`. Search for a recent `claude_chat_created` or `claude_chat_viewed` activity carrying that ID. A recent match confirms the ID, and a read that still fails leaves two explanations. The chat was hard-deleted, through a Compliance API call or by retention-policy expiry, or it belongs to an organization outside your key's scope.

A user deleting the chat in claude.ai is not among those explanations. Such a chat continues to be readable: its `deleted_at` field is populated and its message content is absent. Among deletions, the 404 marks the hard kind.

**Absence of an event.** Two removals leave no delete activity of their own:

- A file that is removed together with its chat gets no `claude_file_deleted` activity.
- A chat that the organization's retention policy removes gets no `claude_chat_deleted` activity.

An empty search for delete events therefore doesn't show that the chat or file survives.

**Records that outlast content.** After a file is deleted, its activity records stay in the feed for the 6-year retention window. Finding a `claude_file_uploaded` record tells you the upload happened. It does not make the file retrievable, because a deleted file's content is gone.